**Q: If I put my Enterprise Frontier Safeguards bucket in `eu-central-1`, Claude inference moves there as well, correct? And can I switch regions later?**

No on both counts. For customer-owned storage in Enterprise Frontier Safeguards (EFS, beta), the bucket's region decides only where AWS stores the bucket's objects. It has no effect on where model inference runs or where Anthropic processes your data. The region is also fixed once chosen.

Create the Amazon S3 bucket and its KMS key in one of these regions:

* `us-east-1` (recommended)
* `us-east-2`
* `us-west-2`
* `eu-central-1`
* `eu-west-1`
* `ap-northeast-1`
* `ap-southeast-2`

Your choice of `eu-central-1` is supported as a storage location.